Projects in Claude Desktop connected to Claude for Government keep ongoing work in one place. A project holds two things: your instructions and folders for Claude to read. To use one, open the project and type what you need. In versions before version 4 where Cowork appears as a tab, projects are found on the Cowork tab.